The execution substrate is the part of a Claude API orchestration mode harness that changes on the way to production. Orchestration mode is a session-level switch, shown in a small Python example, that makes the model fan work out to parallel subagents by default. A production substrate typically gains sandboxed orchestration scripts, durable journaling and budget enforcement. Four patterns sit on top of it and need no modification: the mode reminders, the standing consent in the orchestration tool's description, journaling, and the verification wave that re-checks subagent results.